**Detecting when an agent starts extended thinking**

A client watching a Managed Agents session thread through the Claude API (beta) can be told that the agent has started extended thinking. The preview marks only the start, with no stream of fragments to assemble, and it ends when the `agent.thinking` event arrives. On `GET /v1/sessions/{session_id}/threads/{thread_id}/stream`, the Stream Session Thread Events endpoint, this best-effort signal is requested by putting `agent.thinking` in the `event_deltas[]` query parameter.